**Making history compact earlier for one model**

Roughly 90% of a model's context window is the default point at which a turn on a self-hosted Claude Managed Agents server compacts its history. An operator who wants another threshold can specify a context size in tokens per model, going no lower than `50000`. This works only for models that support compaction. The thresholds belong in the settings file under `compaction.triggers`, keyed by model ID, and have no environment variable equivalent.